A game studio's build engineer wrote a Claude Code mod that summarizes crash reports against a long style guide. His logs show the same pattern on every run: the guide gets stored for reuse, yet no run ever reuses it.

With `$.model.complete` in the mods API, the symptom is `usage.cache_creation_input_tokens` above zero on every call while `usage.cache_read_input_tokens` stays at zero. It has two explanations.

The first is that the prefix, the start of the request up to the cache breakpoint, differs between calls. `system` comes before `prompt` in the prefix, so a call with a different `system` misses the cache. On endpoints other than `api.anthropic.com`, a breakpoint in `system` can also miss when `prompt` starts differently, so the shared text belongs at the start of `prompt`.

The second is that the calls are further apart than the TTL. An entry lasts five minutes after its last use, or one hour with `subagentPromptCacheTtl` set to `1h`.